**Q: Here's an awkward one. While writing up a nonconformance we found the floor had been working from an old print, and the library has a newer one. My instinct is that this mismatch is the real story and should go in the report. Is that how Claude for Manufacturing sees it?**

Yes. The plugin's ncr-writeup skill says that two revisions of a print in circulation is a genuine root cause, and it describes this as one of the most common ones in the industry. Its example is a shop copy at Rev A while the library holds Rev C. The skill says such a discrepancy is probably the finding and belongs in the nonconformance report (NCR), and that it should not be treated as a nuisance to resolve quietly.